A piano practice companion chats with students between exercises. Its developer turned on message threads, a beta feature in which the Claude API keeps the conversation, and then deleted the app's local transcript table as redundant. Now a student who rehearses a sonata for twenty minutes and types a new question gets an error screen.

The failing Messages API request returns a 404 error, with `error.details.error_code` set to `thread_not_found`. Threads are best-effort and short-lived, and an app should plan for one to expire 5 minutes after the last response that the API stored. Recovery takes two steps: send the full conversation again, and start a new thread. Both depend on the app holding every earlier message itself, so the transcript table has to come back. The handler checks for that status and error code, then rebuilds `messages` from the local copy.